**Who does what when an MCP tunnel is compromised?**

*I run the tunnel stack for our Claude Enterprise organization. Should I wait for an admin to finish, or work through everything myself?*

Two people begin at the same time. An Owner, meaning someone with the Owner or Primary Owner role, starts by archiving the tunnel and handles the steps assigned to the Owner, such as revoking the tunnel's tokens.

As the engineer who runs the stack, you start by saving the logs, take the remaining steps, and run the commands in each cluster and host. There is a gate after log saving: continue only for a tunnel that has been archived. The one exception is the check of each tunnel, which isn't limited to archived tunnels.